A notebook cell that generates a document with Claude's Skills runs longer than a typical API call, so a user watching it may conclude that it has frozen. To head off that impression, authors should set timing expectations just before the file creation cell, for instance by saying that Excel generation typically takes 1-2 minutes and that the cell shows [*] while running. Examples should also stay simple and focused. Both instructions come from the Skills Cookbook's skills/CLAUDE.md in the claude-cookbooks repository.